An administrator at an accounting firm that runs on Azure wants the Claude desktop app to connect through the firm's Azure AI Foundry resource. He searches the setting names for "Azure" and finds no key that starts with it.

In Claude Desktop on 3P (third-party), the managed-configuration keys for Azure AI Foundry use the prefix `inferenceFoundry`. The resource's name goes in `inferenceFoundryResource`, which the app shows as "Azure AI Foundry resource name". The address has its own key, `inferenceFoundryBaseUrl`, shown as "Azure AI Foundry base URL".

Both keys are in the Connection category, and both also work with the Admin Console. He has three other ways to deliver them unless a label in a key's entry says otherwise: an MDM (mobile device management) profile, the local configuration file, or a bootstrap server that returns the values.